**Harness and sandbox in Claude Managed Agents**

The harness and the sandbox are two parts of Anthropic's Claude Managed Agents that are kept separate by design. The harness, which Anthropic calls the "brain," calls Claude. The sandbox, the "hands," is where the agent's code runs. The agent loop, the session history, and vault secrets (credentials held in vaults) all stay outside the sandbox.